**`high` and `xhigh` effort in Claude Code**

`high` is the Claude Code effort level for work where verification matters or edge cases are likely, and fixing a bug in an existing codebase is a typical example. `xhigh` sits one step above it and provides deeper reasoning at higher token spend. Fable models, Opus 4.7 and later, Sonnet 5 and later, and Haiku 5.5 offer both levels. Opus 4.6 and Sonnet 4.6 lack `xhigh`, and Claude Code falls back to `high` there.